**Finding model differences and code changes when moving to Claude Opus 5.6**

A developer moving an application to Claude Opus 5.6 on Claude Platform can have two questions: how the model differs from an earlier version, and which code needs editing. Anthropic answers each one in its own document.

For differences measured against Claude Opus 5.5, read the page titled "What's new in Claude Opus 5.6" (https://platform.claude.com/docs/en/models/opus-5-6/whats-new-opus-5-6). To learn which edits your code needs, open the "Claude Opus 5.6 migration guide" (https://platform.claude.com/docs/en/models/opus-5-6/migration-guide).